**Roughly how much work and money does a follow-up take on the cookbook's hosted research agent when it doesn't need to search the web?**

One data point comes from the Claude Cookbook "Hosting your agent" notebook (May 22, 2026), where a Python Claude Agent SDK agent ran on `claude-sonnet-4-6` in Docker. After a container restart, the prompt "Summarize what we have discussed so far." was answered with no tool calls. Its `ResultMessage` reported `num_turns` of 1, 7,108 input tokens, 447 output tokens and a `total_cost_usd` of 0.028029, about $0.028.

The two earlier requests in that conversation ran web searches, and each reported `num_turns` of 3, with `total_cost_usd` values of about $0.050 and $0.084. These figures describe that single run on that model.